"Keep your personal account separate" is an opt-out box in the team-creation flow for the Claude Team plan. Checking it during the upgrade keeps the user's personal Pro, Max, or Ultra subscription active. Without it, an in-place upgrade automatically cancels an individual subscription that was bought directly from Anthropic.